**Q: New here. My Claude federation rule has a `claims` map with a few entries. Which part of the token do those get compared to?**

Each key in a Workload Identity Federation rule's `claims` map is checked against the JWT claim with the same name at the top level of the payload. A key called `environment`, for example, is compared with a top-level `environment` claim, not with a field of that name nested inside another object.

When an exchange fails, go through every key in the map, after checking `sub`. Decode the token to see what sits at the top level:

```bash
jq -rR 'split(".")[1] | gsub("-";"+") | gsub("_";"/") | @base64d | fromjson' <<< "$JWT"
```